EFS access on Claude Platform has a condition tied to health data. Accepting the terms for Enterprise Frontier Safeguards, Anthropic's beta Zero Data Retention offering, opens it only to organizations that don't process protected health information (PHI). Having a Business Associate Agreement (BAA) with Anthropic leaves that condition in place. For organizations with a BAA, EFS is not currently available on Amazon Bedrock or on Claude Models on Google Cloud (Google managed).